**Claude memory: default state by plan**

Memory is the Claude feature that lets Claude reference information it has saved in other chats. It is on by default for the Free, Pro, Max, and Ultra plans, and that default applies on the web, in Claude Desktop, and in Claude Mobile. Team and Enterprise plans are handled differently: on those plans, owners control whether memory is available.